No Managed Agents row, one Messages API row covering all models: this pattern describes search results availability on four of the seven platforms that support `search_result` blocks, the format for giving Claude your own documents to cite. The four are Claude Models on Google Cloud (Google managed), Amazon Bedrock (bedrock-runtime), Amazon Bedrock and Microsoft Foundry. On these, the Messages API is the listed way to use the feature.